An indie game developer spends the day in a terminal and keeps project instructions in `CLAUDE.md`. After trimming the file he wants a quick reading of its size in Claude tokens, without writing a script for a one-off check.

The `ant` CLI can count tokens for the Claude API in one command:

```sh
ant messages count-tokens --model claude-opus-5-6 \
  --message '{role: user, content: "@./CLAUDE.md"}' \
  --transform input_tokens -r
```

The `--message` argument describes a user message, and the file is referenced in its content as `@./CLAUDE.md`. The option `--transform input_tokens` selects the count, which lives in the response's `input_tokens` field. The `--model` flag names `claude-opus-5-6`; because token counts are model-specific, that ID should be the one he uses for inference.